**So our Claude shopping assistant gets the customer's question, but it also sees their profile and a recap of past chats, and people sometimes upload a photo. How much of that belongs in my eval inputs?**

All of it that the entry point needs. The entry point is the function or endpoint that takes a request and produces the answer you plan to grade, so ask what one request into it carries besides the text. The usual candidates are attached files or images (a PDF, or your customers' photos), user metadata or a profile, summarized memory of prior conversations, and a conversation prefix, meaning the earlier turns of the chat. For your assistant, a case would hold the question, the profile, the recap and, where the scenario involves one, the photo.